How much rewriting does a Python codebase need when its Claude API client library moves off 0.x? Little, by design. The existing coding patterns carry over because no method was restructured, and almost every edit that remains is mechanical. A team estimating the work can plan for targeted fixes at individual call sites instead of an architectural change. The release that was deliberately scoped this way, as a small step from the final 0.x version, is 1.x of the `anthropic` Python SDK.